**testing-strategy: frontend code**

The testing-strategy skill in Anthropic's Engineering plugin recommends four kinds of testing for frontend code. It lists component tests first, then interaction tests, then visual regression testing, which looks for unintended changes in appearance, and finally accessibility testing. The line in the skill's SKILL.md file, under "Strategy by Component Type", is "Component tests, interaction tests, visual regression, accessibility". Frontend is one of four component types the skill addresses.